**Sending reasoning back to a recent Claude model**

Reasoning returned to the Claude API in a later request can stop being usable if the history in front of it has changed. This holds today for Opus and Sonnet from version 5.5 onward, for Claude Haiku 5.5, and for versions 5.1 and 5.2 of both Claude Fable and Claude Mythos. On those models each `thinking` block has a `signature` recording its original conversation, and the resent conversation has to agree with it. The name of this check is preserved thinking. Affected models appear on the Prefix checks page, which recommends going append-only.